**Q: Question about my Claude for Education account. Who do I ask?**

Start with your university. Anthropic encourages Claude for Education users to bring any questions about their plan account to their university's administrator or administrators. Much of what shapes the account is handled on the university's side: its designated Primary Owner manages the account and all associated data, the organization determines which Claude services and features you can access, and the university may have internal usage policies. Your Claude for Education administrator is also the person to contact for details of the agreement between Anthropic and your university that governs the account.